Archiving an MCP tunnel on Claude Platform takes effect immediately. An MCP tunnel routes traffic from Anthropic to MCP servers running inside a private network, and the **Archive** action in the Claude Console makes that tunnel stop accepting connections the moment it is applied. The cutoff does not wait for a later time, so a team that still sends agent traffic through the tunnel should finish moving off it first. MCP tunnels on Claude Platform are in research preview, and access is granted by request.